**When two questions share one reply**

Rosa builds training software for new warehouse supervisors. Her app sends Claude a series of scenario questions over one open session and shows each answer on its own card. Now and then two questions come back merged into a single reply, and one card stays blank.

She is using streaming input in the Claude Agent SDK, which lets an application send several messages to a running session. A message sent during tool calls reaches Claude after those calls finish and is answered together with the earlier message.

To have Claude answer each message in its own response, she waits for the previous response's result message, the message that ends a response, before she sends the next one. In TypeScript, her generator awaits a promise that the `for await` loop resolves when the result arrives. In Python, she calls `client.query()` again after the `receive_response()` loop ends.